**Q: Any sample of custom false positive filtering instructions for claude-code-security-review?**

There is one in the repository itself. The anthropics/claude-code-security-review repository includes `examples/custom-false-positive-filtering.txt`, which the documentation for the Claude Code Security Reviewer Action describes as a complete example tailored to a modern cloud-native application. Custom filtering instructions are the plain-text criteria that tell the action which findings to treat as false positives, meaning reports that are not real vulnerabilities. Your own file should have three main sections, HARD EXCLUSIONS, SIGNAL QUALITY CRITERIA and PRECEDENTS, and you reference it in the workflow through the `false-positive-filtering-instructions` input.